**An unrelated pod obtained an Anthropic token: which setting allowed it?**

Imagine a review finding that a pod in a namespace unrelated to inference exchanged its Kubernetes token for Claude API access. One setting that permits this is a federation rule, in Workload Identity Federation (WIF), written broadly enough to accept all of the cluster's service accounts. The value with that effect is `system:serviceaccount:*` in `subject_prefix`, which lets any pod get a federated Anthropic token. The remedy is to tighten the rule's `match` block until it covers only what the workload needs.